**Q: Show me, in the Anthropic Python SDK, how to take one plugin out of a Claude Tag Bundle and confirm the result.**

Retrieve the Bundle's plugins, filter `plugin_ids`, and pass the full edited list to `update`:

```python
client = anthropic.Anthropic()
bundle_id = "capp_011CZkZjLP1cWxj5EtMmdgbq"

current = client.beta.organization.claude_tag.bundles.plugins.retrieve(bundle_id)
keep = [p for p in current.plugin_ids if p != "plugin_01Mr2wP7sU3aJ8vX5cY6nS9t"]

result = client.beta.organization.claude_tag.bundles.plugins.update(
    bundle_id,
    plugin_ids=keep,
)
for plugin_id in result.plugin_ids:
    print(plugin_id)
```

The response to `update` contains the Bundle's new list, so the loop prints what remains. Whatever you leave out of `plugin_ids` is removed, which is why the list comes from a fresh `retrieve` call. Adding a plugin follows the same pattern with an extra ID appended. A Bundle loads plugins into Claude's Slack sessions, and the Claude Tag API that manages it is a beta for Claude Enterprise organizations only.